An open-source maintainer has rules that every contributor follows: certain tests must pass, commit messages have a set shape, and some changes need sign-off. She wants her AI coding assistant to follow the same rules without being reminded each session. Anthropic's guide to CLAUDE.md files, published November 25, 2025, recommends writing exactly these things into CLAUDE.md, the repository file that Claude Code loads at the start of every conversation.

The guide names three items to document: testing requirements, the commit message format, and any approval steps. Its reasoning is that when Claude knows the workflow upfront, it structures its work to match the team's actual process instead of guessing. She adds a short section for each item and commits the file so that contributors using Claude Code share it.